**We take payments through both Square and Stripe. When the month-end-prep skill checks them against QuickBooks, it compares my gross sales totals, doesn't it?**

It compares net amounts instead. The settlements reference in month-end-prep, a skill in Anthropic's Small Business plugin, notes that Square deducts its fees before the payout, so the `amount_money.amount` field is already net of fees. Stripe works the same way: fees are deducted before payout, and its `amount` field is the net figure. The payout should therefore be compared with the net bank deposit in QuickBooks, meaning the amount that reached the bank, and not with the gross sale total, which still includes the portion the processor took as fees.